Two pieces of session identity came to the Claude Code prompt bar in version 2.1.75: a name and a color. The name appears on the bar when the user runs `/rename`. The color applies to the session and can be set by all users. The command that sets it, introduced in the same release, is `/color`.

```
/rename
/color
```